**Multiple entries in the MCP `icons` array**

The `icons` property in the Model Context Protocol (MCP) specification 2026-07-28 is an array, so it can hold more than one `Icon` object. Providing multiple icons supports different display contexts and resolutions. The choice among them falls to the client, which should select the icon most appropriate for its UI requirements.